`allow_mcp_servers` is an optional field for Claude Managed Agents environments with `limited` networking, the deny-by-default policy. It defaults to `false`. When set to `true`, it permits the MCP server endpoints configured on the agent, and those endpoints need no entry in `allowed_hosts`, the environment's list of permitted hosts. In JSON:

```json
{
  "networking": {
    "type": "limited",
    "allow_mcp_servers": true
  }
}
```